To show operators where each key is allowed to appear, a parcel-locker company keeps its own table that recomputes the settings from every request it has sent. The logic has branches for omitted values and for merged edits, and it drifts.

That bookkeeping is unnecessary on Claude Managed Agents. For an `environment_variable` vault credential, `injection_location` records whether the secret is substituted into request headers and bodies, and the response always returns both fields with their resolved values. Creating a credential with `{"header": true}` comes back with:

```json
{ "header": true, "body": false }
```

Omitting the object on an API create resolves to both `true`. After an update such as `{"body": false}`, the response also shows the `header` value that was left untouched. The company can display `header` and `body` straight from the response.